**Can view** and **Can manage**, the custom role settings for the Security posture page in claude.ai, each show a member every comment that the page displays to an Owner. That covers comments other members saved, comments saved before the member got access, and "reasons". Reasons is the page's word for comments on an accepted risk for an automatic control or an information-only control. A member's role does not change which comments the page displays.